A Zoom Video SDK bot on headless Linux may end up with no audio, and the session-join example in the partner-built Zoom plugin from Anthropic's knowledge-work-plugins repository treats this as a common issue. Its answer is a virtual audio speaker, attached while configuring the session context before `joinSession` is called. The example's own code keeps it disabled until the class exists:

```cpp
// Uncomment if you have implemented VirtualSpeaker class
// session_context.virtualAudioSpeaker = new VirtualSpeaker();
```

Once a `VirtualSpeaker` class is written, the assignment goes to `session_context.virtualAudioSpeaker`.